`feedback-analysis` is a skill in the AppFollow AI Toolkit plugin from the Claude marketplace. It analyzes feedback for an app or a collection over a time window. The results include KPIs (key performance indicators) with deltas against the previous window, trends in rating, volume and sentiment, anomaly callouts, and ranked top bugs and feature requests. The matching `/feedback-analysis` command builds the report for an app, a collection, or a chosen subset of a collection's apps.